A solicitor in London holds emails that the other side handed over in one lawsuit, and a colleague wonders whether they could help with a separate claim. The privilege-log-review skill in Anthropic's claude-for-legal repository (litigation-legal plugin) addresses this before any review begins.

According to the skill, in England & Wales under CPR 31.22, documents obtained through disclosure are subject to the implied undertaking. They may be used only for the purpose of the proceedings in which they were disclosed. The skill lists three exceptions: the court grants permission, the disclosing party consents, or the document has been read in open court.

Using such documents without permission for a different matter, a different claim or a commercial purpose is, the skill says, a contempt. Unless one of the three exceptions applies, the emails stay with the original proceedings.